Could an unrelated process in your Kubernetes cluster talk to the MCP servers behind a Claude Enterprise MCP tunnel? It could if it has a network path to the stack's proxy, which doesn't check who is calling. The Helm chart calls that proxy `gateway`, as it does the pods that run it alongside the tunnel client. Confirm that your network plugin enforces policies, because without that enforcement ingress to those pods isn't blocked by the chart's NetworkPolicy.